**`CLIENT_ASSERTION_FILE` and the Expected audience**

`CLIENT_ASSERTION_FILE` gives Linked billing sample code the location of the client assertion, the JWT that authenticates requests to `auth.claude.com`. The developer's identity provider issues this JWT for the app's **Expected audience**. Because the JWT in the file rotates, the samples read it again for each request. Samples that don't use the variable take the JWT in place of `YOUR_CLIENT_ASSERTION_JWT`. Linked billing, which bills Claude API requests to a customer's organization, is in beta.